Lab values land on the wrong dog in a veterinary clinic's front-desk assistant, built on the Claude API with `claude-sonnet-5-5`. Claude asked for two patient charts in one turn, and the developer sent the answers back in whatever order they finished, each in its own message.

This is parallel tool use: one assistant turn carries several `tool_use` blocks, each a request to run a tool. The reply is a single user message with one `tool_result` block per call. Each result names its call through `tool_use_id`, which holds the `id` of the matching `tool_use` block.

```json
{
  "role": "user",
  "content": [
    {"type": "tool_result", "tool_use_id": "toolu_01", "content": "Biscuit: chart A"},
    {"type": "tool_result", "tool_use_id": "toolu_02", "content": "Juno: chart B"}
  ]
}
```

The rule is the same whether the clinic's code ran the lookups concurrently, sequentially, or in a mix.